Server-side context editing, a beta feature of the Claude API, comes with two strategies. Tool result clearing has the type `clear_tool_uses_20250919`, and thinking block clearing has the type `clear_thinking_20251015`. Both run in the API and are applied before the prompt reaches Claude, removing specific content from the conversation history. A developer can configure each strategy independently of the other.